Yesterday afternoon Tomás's Amazon Bedrock account couldn't invoke a particular model. His administrator granted access this morning, but Claude Code on his laptop still seems to treat the model as off limits.

The likely cause is a memory kept by Claude Code's startup model checks. On Amazon Bedrock and on Google Cloud's Agent Platform, these checks record on the local machine which models they found the account can't invoke, and they keep that record for up to a day. Tomás can turn the memory off by setting `CLAUDE_CODE_SKIP_MODEL_ACCESS_MEMORY` to `1` before he starts Claude Code:

```bash
export CLAUDE_CODE_SKIP_MODEL_ACCESS_MEMORY=1
claude
```

This variable requires Claude Code v2.1.285 or later, so he should make sure his installation is at least that version.